Enterprise Frontier Safeguards (EFS) reached three platforms at its beta launch on November 23, 2026: Claude Platform, Claude Platform on AWS, and Claude Models on Google Cloud (Anthropic managed). EFS is Zero Data Retention for eligible organizations that use Claude's most capable models. The next day, November 24, 2026, Anthropic added the data controls API in beta. It sets the Cloud Storage buckets and Cloud KMS keys that EFS uses for a project on Google Cloud's Agent Platform, and setting a key or bucket needs Anthropic's approval.